Preinstalling a Rust tool into a Claude Managed Agents (beta) cloud sandbox with `limited` networking takes more than naming `crates.io` as a reachable host. Any such environment that declares `packages` gets a 400 error from the API unless one boolean is switched on, and registry entries in `allowed_hosts` do not satisfy the check. That boolean is `allow_package_managers`, which is `false` unless set. The Python SDK request below sets it to `True`:

```python
environment = client.beta.environments.create(
    name="benchmarks",
    config={
        "type": "cloud",
        "packages": {"cargo": ["hyperfine@1.18.0"]},
        "networking": {"type": "limited", "allow_package_managers": True},
    },
)
```